**The `hooks` field in `plugin.json`**

The `hooks` field in a plugin's `plugin.json` should not list `hooks/hooks.json`. Claude Code loads that file automatically, so the entry isn't needed. If the path appears in the field anyway, the Claude plugin directory's checks report a warning rather than a blocking finding. To clear the warning, take the path out of the field and keep the file at `hooks/hooks.json` in the plugin.